`approximate` is the required value for `type` inside `user_location`, the parameter that localizes results from the Claude API web search tool. Beside it goes at least one of `city`, `region`, `country` or `timezone`. The `country` field takes a two-letter ISO 3166-1 alpha-2 code, and an unsupported code causes a 400 error. The `timezone` field takes an IANA time zone ID.

```json
{
  "type": "web_search_20250305",
  "name": "web_search",
  "user_location": {
    "type": "approximate",
    "city": "San Francisco",
    "region": "California",
    "country": "US",
    "timezone": "America/Los_Angeles"
  }
}
```